The Privacy Currency Watch file in Anthropic's privacy-legal plugin (claude-for-legal repository) sets out a caveat for the plugin's skills to use. Whenever a skill cites a privacy rule, effective date or threshold, it should note: "Privacy law is moving — this may have changed since my training. Verify at [source]. See `references/currency-watch.md`." The bracketed placeholder is filled with the place where the point can be checked.